**Our nightly agent rediscovers the same gotchas every run**

*We run a Claude Fable 5 agent against our codebase each night. On Monday it works out which build step is flaky, and on Tuesday it works it out all over again. What's the lightest fix?*

Give it somewhere to write things down. Claude Fable 5 performs particularly well when it can record lessons from earlier runs and consult them in later ones. The storage can be very modest: a Markdown file is enough. Provide that place for notes and tell the model to use it, so that Monday's discovery about the flaky step is saved as a lesson and is available for reference when Tuesday's run begins.